Each user turn in Claude for Excel, PowerPoint, Word, or Outlook produces a tree of spans when an organization routes telemetry to its own OpenTelemetry collector, an option on Claude Enterprise and direct-provider deployments. The tree has a single root, which is sent at the end of the turn and not at its start, so the prompt it carries reaches the collector only then. That root span is named `agent.query` and has SpanKind `INTERNAL`. Its children include `agent.stream` and `agent.compaction`, while `file.upload` arrives as a separate root span.